The operating system's secure storage is what Claude Desktop on third-party (3P) uses to encrypt some of its credentials. Examples are the API keys that are saved from the in-app configuration window and the OAuth tokens of managed MCP servers. This encryption covers some credentials only. Conversations and settings aren't encrypted by the app, and their protection at rest depends on the device's full-disk encryption.